Inheriting a fishing-charter booking backend, a contractor finds this line in the Python route that handles notifications from the itinerary agent:

```python
session = client.beta.sessions.retrieve(data.id)
```

It should change. In Claude Managed Agents webhooks (Anthropic's signed POSTs announcing that a resource changed state), `data.id` is deprecated. The payload carries only the event type and resource IDs, so the handler fetches the resource for its current state, and it does so by the ID field named after that resource. For sessions that is `data.session_id`; for a vault credential event it is `data.vault_credential_id`. With `event` returned by the Python SDK's `client.beta.webhooks.unwrap()`:

```python
data = event.data
match data.type:
    case "session.status_idled":
        session = client.beta.sessions.retrieve(data.session_id)
    case "vault_credential.refresh_failed":
        alert_oncall(data.vault_credential_id)
```

The deprecation concerns only the nested field. The top-level `event.id` names the event and remains the key for deduplicating retries.